**Before I delete a big Managed Agents memory store: should I brace my endpoint for one webhook per memory, the way vault deletion sends one per credential?**

No flood is coming. In Claude Managed Agents, deleting a memory store fires a single `memory_store.deleted` event. The deletion cascades to the store's memories and versions without per-memory events, so that one event is the only signal. Vaults behave differently, because a vault deletion also fires `vault_credential.deleted` for each credential.

The event fires even if the store was already archived. When it arrives, no object is left to fetch, so treat it as final and clear whatever you hold for that store. Subscribe to the type before you delete, since subscribing later does not backfill missed events.